Getting attestation changes reliably out of a pipeline that reads all of `GET /v1/compliance/activities` takes one look at parsing and one at timing. Provided no `activity_types[]` filter excludes them, `org_security_control_attestation_updated` activities are already coming in from the Compliance API. What remains is confirming that unfamiliar types and field values are let through, and that Security posture activities surfacing with a past `created_at` get picked up. The additions that cover the timing side are called the 4-hour re-read and the daily 15-day re-read.